A scientific application built on the Claude API may value correct results above a lower bill. The same emphasis on intelligence appears in mathematical work, complex reasoning, tasks that depend on nuanced understanding, advanced coding, and agentic work with high autonomy. Projects like these do best to begin on Claude Opus 5.6 and optimize for efficiency afterward, an order known as the capability-first approach.